**Q: We approved a tool call and attached a huge batch of permission rules to the answer, yet it was treated as denied. Is there a cap?**

There is: 4,096. Version 0.3.295 of the TypeScript Claude Agent SDK changed a permission answer whose `updatedPermissions` holds over 4,096 updates, rules and directories to count as a denial.

A restart doesn't get around it. Version 0.3.296 changed permission answers that arrive after a restart to be parsed like live ones: over 4,096 `updatedPermissions` entries count as a denial, and a malformed list is ignored as a whole. Keep `updatedPermissions` at or under 4,096 and well formed.